**Fine-grained tool streaming: a Bedrock caveat for five older models**

Fine-grained tool streaming, whose request field is `eager_input_streaming`, is generally available on the Claude API, Claude Platform on AWS, Amazon Bedrock, Vertex AI and Microsoft Foundry. For Bedrock, the documentation lists the field for all models. In practice, older Bedrock deployments have returned a 400 on it: Opus 4.5, Opus 4.6, Sonnet 4.0, Sonnet 4.5 and Haiku 4.5.